MCP servers and model gateways that reject headers they don't recognize need an update when self-hosted Claude Managed Agents moves from 0.18.0 to 0.20.0 with trace export in use. The reason is that the 0.20.0 server passes on a second tracing header from the caller in addition to `traceparent`. That extra header is `tracestate`, and it should be added to the allowed headers of each strict MCP server and gateway that your server contacts.